`inference.provider: gateway` is the setting that makes a self-hosted Claude Managed Agents server send its model calls to a model gateway. The `inference.gateway.*` settings and the gateway credential settings under `inference.credentials.*` take effect only with this provider value. Once it is set, four keys become required, and none of them has a default: `inference.gateway.url`, `inference.gateway.format`, `inference.gateway.model_map`, and `inference.credentials.supplier`.